**Q: How does the commerce-agents reference keep figures and order facts grounded, and how is that tested?**

In the `anthropics/commerce-agents` reference, a prompt rule ties each figure, term or order fact to a tool result in the same conversation, and eval cases grade it. The rule lives in `build_static_system` in the `prompt.py` of the role, shopping or merchant.

The evals follow their own pattern: constructed state, one turn, code graders and a replay gate. This replaces having no suite, or having cases that run a whole conversation. The commerce-builder plugin's commerce-evals skill covers it, and the `/author-commerce-evals` command builds the suite. `/review-commerce-agent` compares an existing agent against both patterns.